A freelance developer named Marcus suspects that a large deployment plugin is using up space in every Claude Code conversation, even when he isn't deploying. So far he has only guessed at how much.

Claude Code can give him the number. In his shell, he runs `claude plugin details <name>` for the installed plugin:

```bash
claude plugin details deploy-helper
```

Two parts of the output answer his question. The `Always-on` line is the number of tokens the plugin adds to every session where it's enabled. The per-component rows break the cost down and show which skill or agent contributes most.

With those figures, Marcus can tell whether the plugin is worth keeping enabled and which of its pieces accounts for the largest share.